**Two extra attempts after a replaced rejection message**

Claude Desktop on 3P, in version 18.19841.1 or later, may resend a request twice after the provider rejected its thinking blocks on a model with preserved thinking, and a success on either attempt means the user gets the reply with no error. Don't rely on this, because the extra requests aren't always sent; passing the provider's rejection through untouched remains what the LLM gateway should do. The behavior is triggered when the gateway swaps the provider's message for its own text under status `400` or `422`.